**What top-level Claude API usage counts leave out**

*Our cost dashboard reads `usage.output_tokens` from each Claude API response. We use compaction, the advisor tool and server-side fallback. Does that one field capture everything, and can I split out thinking for those?*

It misses three kinds of model call. Compaction summaries, advisor calls, and attempts made before a fallback are excluded from `usage.output_tokens`, and equally from `usage.output_tokens_details.thinking_tokens`, the field showing the share spent on thinking. Those calls are reported as entries in `usage.iterations`, so your dashboard needs to read that field too in order to see them. You can't split out thinking for them, though, because entries in `usage.iterations` come without a thinking count.